**Zoom Video Management scopes in the Zoom plugin's OAuth reference**

Zoom Video Management is one of the products covered by `granular-scopes.md`, the granular OAuth scopes reference in the oauth skill of the partner-built Zoom plugin for Claude (repository anthropics/knowledge-work-plugins). Its endpoints are sorted into five groups: Channels, Permissions, Playlists, Videos and files. Every scope for these endpoints begins with the prefix `video_mgmt:` and appears in two forms, a plain scope and an `:admin` variant, such as `video_mgmt:read:channel` and `video_mgmt:read:channel:admin`. None of them is listed with a `:master` variant.